Individual creators and small businesses who need legal help with a DMCA takedown can try law school IP clinics, and US users can consult the ABA IP section referral roster. Another route is a regulator's referral service, meaning the Law Society in Scotland, Northern Ireland, Ireland, Canada or Australia, the SRA/Bar Standards Board in England & Wales, a US state bar, or the local equivalent. These suggestions are given to non-lawyer users by the takedown skill in the ip-legal plugin of Anthropic's claude-for-legal repository.